The review-reputation skill in Anthropic's Small Business plugin tells Claude to confirm what the owner can actually honor before drafting win-back messages to lapsed customers, and never to invent a discount, credit, free service or priority slot. Its sample prompt reads:

```
Before I draft these — what's actually on the table for a win-back?

  Something like a discount or a free check-up
  A straight personal note with no offer
  A call from you rather than an email

For the four highest-value names I'd suggest the call. An email to someone
who spent USD 9,000 with you reads as a mailing list.
```